**Three `ant` commands for talking to a session**

`ant beta:sessions connect` opens a chat with a Claude Managed Agents session, and it works only in an interactive terminal. Two other `ant` CLI commands cover the case where no such terminal exists. `ant beta:sessions:events send` delivers the message to the session, and `ant beta:sessions:events list` lets you read the agent's reply.